The callback route of a board-game rules assistant looks only for a `code` parameter, so it crashes whenever a publisher's approval doesn't go through. The reason for the failure is already in the URL. With Claude Platform OAuth, a Beta Service whose behavior can change, `auth.claude.com` reports an authorization failure by adding four query parameters to the app's redirect URI: `error`, `error_description`, `state`, and `iss`.

The handler should check for `error` before it looks for a code. The values are the standard OAuth 2.0 errors from RFC 6749, with one addition: `user_profile_already_linked` isn't in that standard and needs a branch of its own. Errors reach the app this way only when `redirect_uri` matches a URI registered on the app. For any other value, the browser isn't redirected.